To authenticate a request to the Zoom API, an application attaches the header `Authorization: Bearer {access_token}`. The value placed there is an opaque string, not a JSON Web Token (JWT), and it stays valid for 1 hour no matter which OAuth flow issued it. This credential is the access token, one of three token types that the Zoom plugin's oauth skill documents in Anthropic's knowledge-work-plugins GitHub repository.